**`ask` after a reconnect in Claude Managed Agents**

`ask` is the `evaluated_permission` value that marks a custom tool call as needing a `user.tool_confirmation`. In Claude Managed Agents, a call that you already approved still shows `ask` when you reconnect to the paused session. The value therefore doesn't reveal whether approval is outstanding. Check the session's events for your own confirmation; if it is there, send only the call's `user.custom_tool_result`.